**Q: My Claude Code plugin is getting messy, with files piling up everywhere. Any guidance on arranging it, and on where docs should go?**

The plugin-structure skill in Anthropic's plugin-dev plugin recommends logical grouping, which means keeping related components together. Its example is putting test-related commands, agents and skills together. It also suggests creating subdirectories in `scripts/` for different purposes. For documentation, the advice is to include README files at three levels. A README at the plugin root explains overall purpose and usage. READMEs in component directories give specific guidance, and those in script directories cover usage and requirements.